**Local tools and MCP server tools in the Claude Quickstarts `agents` project**

The `Agent` class in the `agents` project of anthropics/claude-quickstarts accepts tools from two places, and a single agent can use both at once. Local tools are Python objects passed straight to the agent. MCP server tools come from MCP servers that the agent is given a description of.

| | Local tools | MCP server tools |
|---|---|---|
| `Agent` argument | `tools` | `mcp_servers` |
| What the list holds in the README's example | A tool instance, `ThinkTool()` | A dictionary describing the server |
| Setup shown in the example | `from agents.tools.think import ThinkTool` | The keys `"type"`, `"command"` and `"args"` |

The two arguments look like this inside the `Agent(...)` call:

```python
tools=[ThinkTool()],  # Local tools
mcp_servers=[
    {
        "type": "stdio",
        "command": "python",
        "args": ["-m", "mcp_server"],
    },
]
```

Here the dictionary's `"type"` is `"stdio"`, its `"command"` is `"python"`, and its `"args"` are `["-m", "mcp_server"]`.

The project's layout reflects both kinds of tool. The `tools/` directory contains tool implementations, native and MCP alike. MCP server connections are handled by utilities in `utils/`, which also holds the message history utilities. The third component, `agent.py`, is in charge of tool execution and of interactions with the Claude API.

One command installs the project's Python dependencies, including the `mcp` library:

```bash
pip install "anthropic>=2.0.0,<3" "mcp>=2.0"
```

It asks for `mcp` 2.0 or later and keeps the `anthropic` library at 2.0.0 or later but below version 3.